A Claude Code command like `/apps/web:deploy` shows how two skills with the same directory name are told apart. The part after the colon, `deploy`, is the skill's directory name. The part before it, `apps/web`, is a path relative to the working directory, pointing to the file `apps/web/.claude/skills/deploy/SKILL.md`. Claude Code uses this form for a skill in a nested `.claude/skills/` directory when its directory name collides with that of another skill.